The Benevity connector lets Claude search Benevity's database of verified nonprofits in three ways: by cause, by location, or by keyword. Keyword search covers local organizations and international ones alike. A user on a paid Claude plan might name a cause such as ocean conservation, a place such as Denver, or simply a term to look for.